**Telling Claude that your tool failed**

Imagine that Claude asks for the weather through a client tool, your code runs the tool, and the weather service is unavailable with HTTP 500. The Claude Messages API lets you report that failure back to the model. Put the error text where the tool's output would normally go, in a `tool_result` block inside the next `user` message, and flag the block as a failure:

```json
{
  "type": "tool_result",
  "tool_use_id": "toolu_01A09q90qw90lq917835lq9",
  "content": "ConnectionError: the weather service API is not available (HTTP 500)",
  "is_error": true
}
```

The flag that does this is `"is_error": true`.